A retirement planner builds a handout with a curve showing what a portfolio might be worth in twenty years. She wants a sentence that tells readers the curve is an estimate and not a record.

The disclosures library in the SEC compliance checklist of Anthropic's Claude for Financial Advisors plugin has a forward-looking template for this case: "Projections and forward-looking statements are hypothetical in nature, do not reflect actual results, and are not guarantees of future results."

That single sentence covers three things: the figures are hypothetical, they are not actual results, and they guarantee nothing. The checklist says to adapt its templates to the firm's approved language. It is a snapshot of the rules as of July 2026, to be verified against current SEC guidance for high-stakes reviews.